# Decision guide: keep Chat and Cowork unified off, or turn it on now?

This guide is for owners of Claude Team organizations where Chat and Cowork unified, the setting that merges chat and Cowork into one conversation, is currently off. The dates below don't apply to organizations with zero data retention.

**Why it may be off.** On December 1, 2026, the unified Claude experience turned on by default for eligible existing organizations, as it is for new ones. It stayed off if an owner had turned it off or chosen "Keep disabled." It also stayed off if Cloud code execution and file creation was off. In that second case, when no owner has turned Chat and Cowork unified off, enabling the code execution setting before the deprecation date switches the new experience on at once.

**How long off can last.** The separate chat and Cowork experience ends on February 1, 2027. The organization then moves to unified Claude, and Cloud code execution and file creation is on even if it was saved off. Owners keep the ability to limit network access, connectors, scheduled tasks, and Computer access. Before that day, users should type "/export" in every Cowork task on their computer that they want to keep.

**What waiting costs.** Apart from new model launches, no new features are planned for the separate experience. They are planned only for the unified one, and Anthropic recommends turning it on before February 1, 2027.

**What to weigh on spending.** Tasks that run code or work with files can consume more of a member's seat allowance than a quick chat. With usage credits on, work past the allowance is billed at standard rates, up to any organization-wide spend limit in Organization settings > Usage. Some organizations can also set per-member limits.